**How Messages API blocks map to span parts**

Messages API content blocks are converted to typed parts when the Anthropic Python SDK records content on OpenTelemetry spans (beta, with `traces.content_mode` set to `content`).

| Block | Part in the span |
|---|---|
| `text` | `{"type": "text", "content": "..."}` |
| `thinking` | `{"type": "reasoning", "content": "..."}`, with the `signature` field dropped |
| `tool_use`, `server_tool_use`, `mcp_tool_use` | `{"type": "tool_call", "id", "name", "arguments"}` |
| `tool_result` and server tool results | `{"type": "tool_call_response", "id", "response": [...]}` |
| `image`, `document`, anything else | `{"type": "anthropic_image"}` and so on |

The last row records the type only, never the data.